**Model permissions for Bedrock and Agent Platform**

`bedrock:InvokeModel` and `bedrock:InvokeModelWithResponseStream` are the actions to limit in the IAM policy for Claude Code self-hosted sessions on Amazon Bedrock. After submitting use case details, create the policy and restrict both actions to the inference profiles your sessions use and the foundation models behind them. `aiplatform.endpoints.predict` is the counterpart on Google Cloud's Agent Platform (formerly Vertex AI): enable the API, request model access, then create a custom role with only that permission. Self-hosted environments are in public beta on Team and Enterprise plans.